# Code Review: A Claude Code Plugin That Users Turn On From claude.ai

The change under review adds a dependency to `.claude-plugin/plugin.json` and a setup instruction telling users to turn `deploy-kit` on for their claude.ai account.

```json
{
  "name": "deploy-kit",
  "version": "3.1.0",
  "dependencies": [
    { "name": "secrets-vault", "version": "~2.1.0", "marketplace": "your-marketplace" }
  ]
}
```

**Comment 1: how this copy loads.** A plugin turned on for a claude.ai account is loaded by Claude Code as `<name>@synced`, here `deploy-kit@synced`, and that copy has no marketplace. The dependency entry names a marketplace, so Claude Code counts it as met in either of two situations: the user has `secrets-vault` installed from `your-marketplace` and enabled, or the user has a claude.ai plugin named `secrets-vault` enabled from their claude.ai account.

**Comment 2: the range still applies, with one exception.** If the dependency came from its marketplace, `~2.1.0` is compared with the installed copy's version. If it is the same-named claude.ai plugin, the range is compared with that plugin's `version`. A claude.ai plugin that states no `version` passes the check, so `~2.1.0` doesn't screen out such a copy.

**Comment 3: the setup instruction is incomplete (change requested).** It mentions only `deploy-kit`. Add a line telling users to turn on `secrets-vault` in claude.ai too, or to install it from its marketplace.

**Comment 4: the match has a precondition.** A claude.ai plugin meets the entry only when `deploy-kit` itself loads from claude.ai. For a user whose `deploy-kit` loads some other way, enabling `secrets-vault` on claude.ai doesn't satisfy the dependency.